Chat, Claude Code, and Claude Cowork differ in which plans can use them within the Claude apps. Chat is available on all plans, including Free. Claude Code and Claude Cowork are available on five plans: Pro, Max, Ultra, Team, and Enterprise. Free is the one plan type missing from that list.